`.env` is updated by the second half of the last command in a no-gap change to a Claude Enterprise MCP tunnel on Docker Compose. After the first Compose project is removed, this part deletes any `COMPOSE_PROJECT_NAME` line, appends one with the new project's name from `NEW`, and clears the `OLD` and `NEW` variables:

```bash
sed -i."${NEW:?}" '/^COMPOSE_PROJECT_NAME=/d' .env && rm ".env.$NEW" &&
  printf '\nCOMPOSE_PROJECT_NAME=%s\n' "$NEW" >> .env && unset OLD NEW
```

Afterward, `docker compose ps` shows the new project's containers.